**Questions and answers about the Morningstar connector for Claude**

*How many tools does the Morningstar connector include, and what are they called?*
It includes six. They are `morningstar-fund-holdings-tool`, `morningstar-screener-tool`, `morningstar-articles-tool`, `morningstar-analyst-research-tool`, `morningstar-data-tool` and `morningstar-id-lookup-tool`.

*Where is the connector listed?*
Its page is in the Claude marketplace, at claude.com/marketplace/plugins/morningstar-connector. The page shows an "Add to Claude" link for adding the Morningstar connector to Claude.

*What tagline appears under the Morningstar name?*
The tagline reads "Up-to-date investment and market insights."

*What does the marketplace page say the connector is for?*
The page claims that the connector makes it simple for people to power their AI apps and tools with Morningstar's content, which the page calls "trusted."

*What kinds of Morningstar material does it reach?*
The marketplace description speaks of "a growing library of AI-ready capabilities" and names key investment data, market analysis and global analyst research among them.

*Do any tool names echo that description?*
Two of them share words with it. The description mentions global analyst research, and one of the six tools is `morningstar-analyst-research-tool`. It also mentions key investment data, and another tool is `morningstar-data-tool`.

*Is there a tool with screener or fund holdings in its name?*
Both appear in the Morningstar connector's tool list, as `morningstar-screener-tool` and `morningstar-fund-holdings-tool`.